**Applying a `CLAUDE_STREAM_IDLE_TIMEOUT_MS` change in `gateway.yaml`**

`gateway.yaml` is the file that the Claude apps gateway reads at boot, so saving an edit doesn't finish the job. After adding `CLAUDE_STREAM_IDLE_TIMEOUT_MS` to a policy, restart the gateway so that it reads the edited file. Next, have developers restart Claude Code, which is how they receive the value. The order is gateway first and Claude Code second.